Respond to Review Case is a beta endpoint of the Claude API, called as `POST /v1/compliance/review/cases/{case_id}/respond`. An organization uses it to send Anthropic its conclusion on a compliance review case, which is a record of the organization's messages that Anthropic flagged and sent to it for review. Sending a response has a permanent effect: it closes the case, and a closed case can't be reopened. The conclusion should therefore be final before the request goes out.